Elena is running a demo, and the agent building her app seems to have gone quiet. She needs to see whether it is still working and, if it is stuck, to end the run.

The onboarding guide of Anthropic's archived riv2025-long-horizon-coding-agent-demo gives two checks. The first runs `aws logs filter-log-events` on the CloudWatch log group `/aws/bedrock-agentcore/runtimes/<YOUR_RUNTIME_ID>-DEFAULT`, and the guide's example covers the last 5 minutes. The second lists recent commits on `agent-runtime`, the branch that holds the agent's output:

```bash
gh api "repos/YOUR_ORG/YOUR_REPO/commits?sha=agent-runtime&per_page=5" \
  --jq '.[] | .sha[:8] + " " + .commit.author.date + " " + (.commit.message | split("\n")[0])'
```

A stuck session, meaning a single agent run, is stopped with the session ID taken from the GitHub issue comment:

```bash
make stop-session SESSION_ID=<id-from-issue-comment>
```